Before a long holiday break, a developer at a greenhouse automation company decides to refresh the certificate early on the stack that lets Claude read sensor data. The certificate still has about two months left, and the manual run reports that it skipped the work.

That result is expected. When the setup component renews the server certificate of a Claude Enterprise MCP tunnel, its log tells the outcomes apart, on both Helm and Docker Compose:

| Log line | Meaning |
| --- | --- |
| `certificate renewal completed successfully` | The renewal succeeded. |
| `not yet due for renewal; skipping` | The certificate has more than 30 days left. |

Two months is more than 30 days, so the developer sees the second line. On Helm, the line is in the renewal Job's log, read with `kubectl -n mcp-tunnel logs job/renew-now` before that Job is deleted.